# Design Note: Why Asking Claude About Dependencies Produces a Graph

A sequence written as a list records position and nothing else. In a syllabus, Week 6 follows Week 5 whether a prerequisite forces that order or whether habit or a textbook's arrangement produced it. Someone reading the list cannot tell which placements are required. A graph can carry that missing information, because it separates the forced links from the habitual ones and exposes the places with room to rearrange.

This is why the wording of a request to Claude matters. Asking "which topics depend on which" is a request for structure, and it is the phrasing that gets Claude to draw a graph as part of its chat answer. The graph, in turn, shows where the flexibility in the sequence lies.

Nothing in that question is specific to teaching a course. It applies to anything being put in order where some items build on others, including:

- a training plan
- an onboarding path
- a reading list

In each case the person asks Claude which items depend on which and gets a view of what has to stay in order and what can shift.

The format can also outlast a single conversation. A teacher who wants the same kind of dependency map for next semester's course can ask Claude to turn it into a skill, the way to reuse the format later.

To try the approach, open Claude on web or desktop at claude.ai, attach the syllabus whose middle weeks keep moving around, and ask which topics depend on which.